**Design note: answering repeated questions about a product manual (Claude API, TypeScript)**

*Context.* Our support tool sends the same product manual, about 50KB of text, to `claude-opus-5-6` with every request. Only the user's message changes. We call the Claude API through the TypeScript SDK, `@anthropic-ai/sdk`.

*Decision.* We use prompt caching, which lowers cost when identical context is sent again across requests. The manual goes in the `system` prompt, and we turn caching on in its simplest form, automatic caching. That takes one top-level parameter on `client.messages.create`, namely `cache_control: { type: "ephemeral" }`. With it set, the API caches the last cacheable block of the request.

```typescript
import Anthropic from "@anthropic-ai/sdk";

const client = new Anthropic();

async function summarize(largeDocumentText: string) {
  return await client.messages.create({
    model: "claude-opus-5-6",
    max_tokens: 16000,
    cache_control: { type: "ephemeral" },
    system: largeDocumentText,
    messages: [{ role: "user", content: "Summarize the key points" }],
  });
}
```

`cache_control` sits beside `model`, `max_tokens`, `system` and `messages`, at the top level of the request object.

*Consequences for the budget.* Three limits go into our forecast:

1. The first request is billed at full cost. Savings begin with the requests that follow it.
2. The discount covers the cached portion only. Anything outside that portion gets no reduction.
3. The saving on the cached portion is on the order of 90%, but a cache read is priced differently from model to model. We treat 90% as a rough guide and redo the forecast if we change models.

*When this decision stops applying.* A job that sends a document exactly once has no later request to receive the discount, so the reasoning above gives it no saving.